Gareth works entirely by keyboard on a quarterly sales summary. He has managed to select an object in the middle of his doc, but he can't see how to get at the controls that belong to it without clicking. In Claude Docs the key is Return on a Mac, which is the key labeled Enter on Windows keyboards. With the object selected, pressing it moves into that object's controls. The shortcut applies in a doc he can edit. A placeholder, meaning a section Claude hasn't written yet, has its own listed behavior: with a placeholder selected, Return or Enter adds a new line below it.